An aircraft maintenance instructor has a 55MB PDF manual and wants its tables of inspection intervals pulled out for a class handout. He knows Claude lists a 30MB maximum per file for uploads and downloads, so he has started cutting the manual into chapters by hand.

Claude's code execution and file creation feature treats large PDFs differently. For a PDF over 30MB, Claude can process it through its computing environment, the sandboxed space where it writes and runs code. The document is not loaded into the context window, meaning the material Claude holds in view during the conversation.

With the feature turned on, he can ask Claude to extract the tables and put them in an Excel spreadsheet or Word document. The feature is available on Free, Pro, Max, Ultra, Team and Enterprise plans across the web, Claude Desktop and Claude Mobile.